A Java developer on a trivia game wants her server to ask Claude questions through Amazon Bedrock. The 2.x artifacts `anthropic-java` and `anthropic-java-bedrock` are already in her build, and she needs to point the client at Bedrock.

The Anthropic Java SDK does this with a backend, the object that directs the client to Bedrock. She passes `BedrockBackend.fromEnv()`, from the package `com.anthropic.bedrock.backends`, to the client builder. Requests then go through `client.messages().create(params)` with a Bedrock model ID, here the ID for Claude Opus 4.6 on `bedrock-runtime`:

```java
import com.anthropic.client.AnthropicClient;
import com.anthropic.client.okhttp.AnthropicOkHttpClient;
import com.anthropic.bedrock.backends.BedrockBackend;
import com.anthropic.models.messages.MessageCreateParams;
import com.anthropic.models.messages.Message;

void main() {
    AnthropicClient client = AnthropicOkHttpClient.builder()
        .backend(BedrockBackend.fromEnv())
        .build();

    MessageCreateParams params = MessageCreateParams.builder()
        .model("global.anthropic.claude-opus-4-6-v1")
        .maxTokens(1024L)
        .addUserMessage("What is the capital of France?")
        .build();

    Message response = client.messages().create(params);
    response.content().stream()
        .flatMap(block -> block.text().stream())
        .forEach(textBlock -> IO.println(textBlock.text()));
}
```

The final lines print each text block of the reply.